**Reference sheet: `using` directives for three Files API programs**

C# programs that use the Claude Files API import different namespaces depending on the job. All three below start with `AnthropicClient client = new();` and await methods on `client.Files` (Anthropic C# SDK 12.41.0 or later, no beta header).

**Download only.** `System.IO` and `Anthropic` are enough. `Download` takes the file ID as a string and returns an `HttpResponse`, and every resource is disposed:

```csharp
using System.IO;
using Anthropic;

AnthropicClient client = new();

using var download = await client.Files.Download("file_011CNha8iCJcU1wXNR6q4V8w");
await using Stream body = await download.ReadAsStream();
await using FileStream target = File.Create("output.csv");
await body.CopyToAsync(target);
```

**Upload and print the result.** `Upload` takes `FileUploadParams` and returns `FileMetadata`, so `Anthropic.Models.Files`, the home of the Files API types, joins the list. A program that builds its own `BinaryContent` and writes the file's ID to the console opens like this:

```csharp
using System;
using System.IO;
using Anthropic;
using Anthropic.Core;
using Anthropic.Models.Files;
```

**Upload, then send a message.** Two more directives are added, `System.Collections.Generic` and `Anthropic.Models.Messages`. This program puts the uploaded file into a `UserMessageParam`, with `meta` as the upload's `FileMetadata`:

```csharp
Content = new List<ContentBlockParam>
{
    new DocumentBlockParam { Source = new FileDocumentSource { FileID = meta.ID } },
    new TextBlockParam { Text = "Summarize this document." },
},
```

The property on the source is spelled `FileID` and the one on the metadata is `ID`. The text block holding the prompt is listed after the document block.